Tomás, a revenue analyst, wrote reusable instructions so Claude could pull account data for his weekly report. To make it work quickly, he pasted an API key into the instructions, and now he wants to share them with his team.

What Tomás built is a Claude skill, a set of instructions that tells Claude how to do a specific task. Skills should never contain API keys or other credentials. When a skill needs authenticated access, it should use a connector, the component that gives Claude access to tools such as Salesforce, Google Drive or GitHub.

Tomás should remove the key and have the skill rely on a connector before he shares it. His organization's admins should also include this rule in two places: the training given to champions, the power users who build for their teams, and the skill-vetting process.